In Manual mode, Claude Code may stop and ask for approval when Claude wants to look inside a file that sits outside your working directories. That prompt applies to most files in such locations, though not to all of them. It comes from the built-in tool that Claude uses to get a file's contents, which is named `Read`.